**Two errors sharing one alert**

The monitoring for a parking-meter app fires the same "proof request failed" message for every non-success status. The on-call developer cannot tell a bug in their code from a timing gap.

The status code separates them. On `GET /v1/compliance/transparency_log/inclusion`, the Compliance API endpoint that proves an event is in the beta Access Transparency transparency log, the codes mean:

| Status | Cause |
| --- | --- |
| `400` | `leaf_index` is missing or is not a non-negative integer |
| `404` | The latest published checkpoint does not cover that position |

A checkpoint is the signed statement committing to every entry so far. A `400` points at the request, for example a value of `-1`. A `404` means the index was well formed but is not covered. Every transparency log endpoint also returns `404` until the organization's log is created by its first recorded event.